Anything that was never written down, or that was written somewhere an AI agent cannot access, does not exist as far as that agent is concerned. A human-agent team answers this by doing its work openly and supplying its agents with wide context. Claude Academy's "Building Effective Human-Agent Teams" course names the practice working in public and giving agents broad context.